**`client.beta.vaults.credentials`: create and list**

`client.beta.vaults.credentials` is the beta credentials resource of the Anthropic Python SDK, nested under vaults. `create(vault_id, **params)` sends POST /v1/vaults/{vault_id}/credentials and returns a `BetaManagedAgentsCredential`. `list(vault_id, **params)` sends GET /v1/vaults/{vault_id}/credentials and returns `SyncPageCursor[BetaManagedAgentsCredential]`. Both methods take the ID of the parent vault as their first argument. In the example, `client` is an SDK client and `params` is a dictionary of keyword arguments.

```python
credential = client.beta.vaults.credentials.create(vault_id, **params)
credentials = client.beta.vaults.credentials.list(vault_id, **params)
```